**`disableWindowsBashCommandSplit` and the Windows Bash fixes**

`disableWindowsBashCommandSplit` turns off the command split in Claude Code on Windows. It is named in the 2.1.336 changelog entry that widened a group of Bash fixes first shipped in version 2.1.335, namely the long-command, path-hint and working-folder fixes. From Claude Code 2.1.336 on, those fixes also apply on Team, Enterprise and API keys.